# The NDA Triage Report in Anthropic's Legal plugin

The Legal plugin in Anthropic's knowledge-work-plugins GitHub repository includes a skill called triage-nda, invoked as `/triage-nda`, which screens incoming non-disclosure agreements (NDAs). Step 5 of its workflow tells Claude to present the findings as a structured "NDA Triage Report".

The report opens with a six-field header:

```
## NDA Triage Report

**Classification**: [GREEN / YELLOW / RED]
**Parties**: [party names]
**Type**: [Mutual / Unilateral (disclosing) / Unilateral (receiving)]
**Term**: [duration]
**Governing Law**: [jurisdiction]
**Review Basis**: [Playbook / Default Standards]
```

The classification corresponds to standard approval (GREEN), counsel review (YELLOW) or full legal review (RED). The last field records whether the screen rested on the organization's NDA playbook or on the skill's default standards.

Four parts follow the header. A Screening Results table lists criteria such as Mutual Obligations, Definition Scope, Term and Standard Carveouts, and gives each one a status of PASS, FLAG or FAIL along with notes. Issues Found comes next. Every issue is rated YELLOW or RED and has three entries: "What" describes it, "Risk" says what could go wrong, and "Suggested Fix" offers specific language or an approach. A Recommendation then names the next step, which is to approve, to send for review with specific notes, or to reject or counter. The report ends with a numbered list of Next Steps.

The skill also asks for two caveats. When the NDA is part of a larger agreement, such as a confidentiality section in an MSA, Claude is to note that the broader agreement context may affect the analysis. In every case, Claude is to state that the triage is a screening tool and that counsel should review any items the user is uncertain about.